# Worked example: a keyless Foundry setup for the Claude Office add-in

An admin runs `/claude-for-msft-365-install:setup` to point the Claude Office add-in for Excel, Word and PowerPoint at Azure AI Foundry. The resource has a Claude model deployed, which is a prerequisite, and its endpoint is `https://contoso-foundry.services.ai.azure.com`, so the resource name is `contoso-foundry`.

**Choosing authentication.** The key-based route would mean copying **KEY 1** from **Keys and Endpoint** in the Azure Portal and capturing it as `azure_api_key` beside `azure_resource_name`, with no model config because the add-in detects deployed Claude models itself. This admin picks the keyless route, which avoids distributing the key: users sign in with their own Entra identities. The organization's Entra app gets the Azure Cognitive Services `user_impersonation` permission, and each user is granted the **Cognitive Services User** role on the resource.

**Consent.** Keyless Foundry always needs admin consent on the Cognitive Services permission. The key-based route would have needed none unless per-user config was added.

**Splitting values.** Step 3 asks whether any captured value differs between users. Nothing does here, so everything goes in the manifest and per-user config is skipped. Had one key been unique per user, it would go to per-user config and the rest to the manifest.

**Building and validating.** The plugin generates one manifest per Office host from the org-wide values:

```bash
node "${CLAUDE_PLUGIN_ROOT}/scripts/build-manifest.mjs" office manifest.xml \
  azure_resource_name=contoso-foundry entra_sso=1 graph_client_id=<value> \
  entra_scope=https://cognitiveservices.azure.com/.default gateway_auth_source=entra
npx -y office-addin-manifest validate manifest.xml
```

For the Outlook host, the same script takes `outlook manifest-outlook.xml` as its first two arguments, and that file is validated separately.